To decide how far Claude may go when CI test failure rate drifts from its baseline, a team can map each size of deviation to one action: log at one sigma, diagnose with a short tool list at two, and propose a pull request or a rollback runbook at three. Louis Claxton's AI-native SDLC playbook, published by Anthropic on August 21, 2026, writes that mapping as a version-controlled file for its Stage 6 closing-the-loop play. The file is `bands.yaml`:

```yaml
metric: ci_test_failure_rate
baseline: rolling_30d
rules: western_electric
tiers:
  1sigma: { action: log }
  2sigma: { action: diagnose,
            tools: "Read,Grep,Bash(gh run view *)" }
  3sigma: { action: propose,
            routes: [pull_request, runbook:rollback-deploy] }
```